**The deprecated `includeContext` values in MCP Sampling**

`includeContext: "thisServer"` and `includeContext: "allServers"` are Deprecated values of the `includeContext` field in the Sampling feature of the Model Context Protocol (MCP). They were deprecated in specification revision 2025-11-25. Their earliest removal follows that of Sampling under SEP-2577, which is the first revision released on or after 2027-07-28. The migration path is to omit the `includeContext` field or to set it to `"none"`:

```
includeContext: "none"
```